Two people on an app team hit the same wall. Lucía starts `claude` in a terminal with `--plugin-dir` and it exits. Ben, working in Xcode, sees a similar refusal. Both messages name `disableSideloadFlags` and add `Plugins, custom agents, and MCP servers can only be loaded from sources your administrator has approved.`

`disableSideloadFlags` is a Claude Code managed setting that switches off the flags for loading plugins, agents and servers from arbitrary paths.

Lucía has two options: load her plugin from an approved marketplace (a catalog Claude Code installs plugins from), or ask the administrator to remove the setting.

Ben's request is more specific. When the message shows up in Xcode, whether it names `--mcp-config` or `--plugin-dir`, the fix is to ask the administrator to allow Xcode's MCP server.